Some customers with an Anthropic Business Associate Agreement (BAA) want two things at once: production Claude API traffic in a HIPAA-ready configuration, and Claude Code running with zero data retention (ZDR). One first-party (1P) API organization can't provide both, since it can't have HIPAA readiness and ZDR together. The arrangement that works is separate organization IDs, one HIPAA-ready and one with ZDR enabled.